**Create tunnel**, found in claude.ai under **Organization settings > Tunnels**, is where an Owner of a Claude Enterprise organization makes a new MCP tunnel. The Owner enters a name, which can't be changed later. Two values are then copied for the deployment: the **Tunnel ID**, which starts with `tnl_`, and the **Domain**, which looks like `abc123.tunnel.anthropic.com`.